**What exactly is a "manifest" in a Claude Code plugin? People keep mentioning it.**

It's one JSON file, `plugin.json`, which lives in the plugin's `.claude-plugin/` directory. The file has three jobs. It holds the plugin's metadata, such as its name, version and author. It lists the `userConfig` values, which are the settings Claude Code asks the user to fill in. And it declares any component that you either write inline in the file or store somewhere other than its default location.

So if someone says "add that to the manifest" while talking about a Claude Code plugin, they mean editing `.claude-plugin/plugin.json`.